**Does picking `agent_token_header` instead of `auth` change who can see the agent token inside a self-hosted Claude Managed Agents session?**

No, the two MCP entry fields behave alike here. With either one, the server doesn't give the agent's signed JWT to the model or to the worker that runs the agent's shell and file tools. If the MCP server repeats the token in an answer, the server replaces it with `[agent token removed]`.

The replacement covers only a simple echo, such as the token in an MCP tool's error message. An MCP server can still write the token into a tool result in pieces or in another encoding. The model reads that result, and so can anyone who can read the session's events, the worker included.